**Running a task every two hours**

When no preset frequency matches the rhythm you want, a Claude Code cloud scheduled task (research preview) can take a cron expression instead. Every two hours is written as:

```text
0 */2 * * *
```

Once per hour is the fastest cadence allowed, so anything more frequent gets refused. Two routes lead to the setting. In the CLI, run `/schedule update`. On the web, finish creating the task, then open its edit dialog and pick **Custom**.